**Q: What does the response look like when I retrieve a memory version? I'd like to sketch a data model before calling it.**

Here is Anthropic's example 200 response, with placeholder values, for the Claude API's beta endpoint `GET /v1/memory_stores/{memory_store_id}/memory_versions/{memory_version_id}`:

```json
{
  "id": "id",
  "created_at": "2019-12-27T18:11:19.117Z",
  "memory_id": "memory_id",
  "memory_store_id": "memory_store_id",
  "operation": "created",
  "type": "memory_version",
  "content": "content",
  "content_sha256": "content_sha256",
  "content_size_bytes": 0,
  "created_by": {"session_id": "x", "type": "session_actor"},
  "path": "path",
  "redacted_at": "2019-12-27T18:11:19.117Z",
  "redacted_by": {"session_id": "x", "type": "session_actor"}
}
```

That's thirteen top-level fields describing one change in a memory's history. The `type` is `"memory_version"`, and `"created"` is one example of an `operation` value. Model `content`, `path`, `content_size_bytes`, and `content_sha256` as nullable, since a redacted version returns them as `null`.